# The Plugins page in Claude

Claude gathers plugins, skills, and connectors on a single Plugins page, where users find, add, and manage all three. It takes the place of the separate Skills, Connectors, and Plugins tabs. The entry once called Customize reads Plugins in the sidebar, in the chat menu, and in settings.

## Availability

The page works on the web and in the Claude Desktop app, and its arrival depends on the plan. Free, Pro, Max, and Ultra plans received it ahead of organizations and already have it. Team plans get it through a gradual rollout that starts on November 30, 2026. Enterprise plans follow in the weeks after that, with the page on by default.

## Layout

At the top sits a section named Your plugins, placed above the plugins available to browse. It includes plugins from the user's organization and plugins that others have shared with the user.

Several features help with navigating the list:

- **Quick filters** narrow the list to skills or to connectors, and every card shows which type it is.
- **Categories** organize browsing by topic, department, industry, or everyday life.
- **A shared detail page** means that plugins and connectors open in the same layout.
- **Directory labels** mark each public plugin as either Verified or Community.

A user who wants to see only connectors therefore applies a filter on the Plugins page instead of switching to a dedicated tab, and a user looking for something suited to a particular department browses by category.